**Q: I filled in the OpenTelemetry form under Monitoring in the admin console's Data and privacy settings, so I assumed all our Claude Code usage would show up in that collector. It doesn't. What did I miss?**

That form is for Cowork. The OpenTelemetry form under **Monitoring** in Data and privacy settings applies to Cowork sessions only. Neither the Claude Code terminal CLI nor the Code tab in the Claude Desktop app exports to a collector that you set there. To collect Claude Code telemetry for all users, administrators can set `CLAUDE_CODE_ENABLE_TELEMETRY` and the `OTEL_*` exporter variables in the `env` block of the managed settings file.